**Q: Is it true that Wondr Health's clinicians and coaches tested the Wonda AI coach themselves, without needing engineers?**

Yes. A testing console built in Next.js and hosted on Vercel gave Wondr Health's clinical and coaching teams direct access to Wonda, the Claude-powered coach built with Blank Metal, with no engineering support required. They could test its responses across six user personas, each built with realistic simulated metadata. Wondr's team put 700+ questions through Wonda before any real participant met it, covering onboarding workflows, human escalations and specific questions about Wondr content.